**Worked example: sizing MCP tunnels for a Claude Enterprise organization**

A platform team uses MCP tunnels to let Claude reach its MCP servers. It has 7 current tunnels, 2 research preview tunnels in claude.ai, and 3 archived tunnels. It wants to add 98 routes for MCP servers and 4 routes for OAuth authorization servers, and to run the tunnel stack (the deployed software containing the tunnel client and proxy) in two clusters.

*Tunnels.* An organization may have 10. Archived tunnels don't count, but research preview tunnels do, so the total is 7 + 2 = 9. One more fits. At 10, claude.ai shows "Limit of 10 tunnels reached".

*Routes.* A tunnel takes at most 100, and OAuth authorization server routes count like any other. The planned total is 98 + 4 = 102. Placing all of them on one new tunnel would not just lose two routes. Above 100 the stack's tunnel client can't connect, and none of its routes work. The team puts 90 on the new tunnel and moves 12 to an existing tunnel that has room.

*Tunnel clients.* Each pod or host that runs the stack is one client, and a tunnel allows 4 at a time. Two pods in each cluster would make 4. The recommended ceiling is 3 across all clusters and hosts, because a change can add a client. A fifth client is over the limit, where a client can connect at first and be refused when it later reconnects. The team runs two pods in one cluster and one in the other.